**How to debug a Claude Managed Agents session in the Console without writing code**

The Console session viewer lets you inspect a Managed Agents session before you write anything to parse its event stream. You need the Developer or Admin role, since only Developers and Admins can use it.

1. **Open the viewer.** In the Console sidebar, choose Managed Agents, then Sessions.
2. **Find the session.** Each row in the list gives the ID, name, status, agent, tokens in/out, and cost. Search by ID if you have one, or filter by status or created time.
3. **Get oriented.** The timeline minimap gives each thread its own lane in multiagent sessions.
4. **Read the transcript.** Entries are grouped by model request and include thinking, tool calls with their inputs and results, and streaming text.
5. **Narrow it down.** Type into the Filter events box, which matches on ID, type, tool name, or text. Press Enter to move from one match to the next.
6. **Open the Inspector.** Press `d` to toggle this side panel. Its five tabs are Session, Events, Tools, Resources, and Threads.
7. **Export what you found.** Copy the transcript or download it as JSON. With a filter active, the export contains the filtered result, so clear the filter first if you want everything.
8. **Link to the exact event.** Append `?event={event_id}` to the session URL, replacing the placeholder with the event's ID. The link leads directly to that event, which makes it a useful addition to an error report.